**Showing an agent's reply in the browser**

For a reply from a Claude Managed Agents session to appear in a web page, something has to read the session, and reading is done by streaming the session's events. In Anthropic's Research Desk workshop a server route takes that role. It opens the stream and passes every event on to the browser, one SSE frame per event:

```ts
client.beta.sessions.events.stream(...)
```

The route file is `src/app/api/desk/stream/route.ts`, and the part that participants write there is marked TODO(workshop-2).